Looking for **Connect tokens** on an existing MCP tunnel's page in claude.ai and finding no such section is a reason to pause a Claude Enterprise Docker Compose setup. So is spotting a **Beta** badge or the words **Beta token** there. Each of these identifies a research preview tunnel, and the guidance to read first for that kind of tunnel is titled "Upgrading from research preview".